**One certificate per upload, two per tunnel**

Eight kilobytes, PEM encoding and exactly one certificate: those are the format limits on a certificate authority (CA) upload for MCP tunnels on Claude Platform (research preview). A second CA therefore takes a second request. An outgoing CA and its replacement can both be active, since the ceiling is two at once, and rotation can happen with zero downtime. Each one is sent with `POST /v1/tunnels/{tunnel_id}/certificates`, where `{tunnel_id}` identifies the tunnel.